**Q: We're on Claude Enterprise and I'm writing a parser for the Compliance API's effective settings. Which compliance-arrangement settings get reported for our kind of organization?**

For Claude Enterprise organizations, the response from `GET /v1/compliance/organizations/{organization_id}/settings` reports these settings:

- Claude Code zero data retention
- customer-managed encryption keys (CMEK)
- US-only inference
- the HIPAA configuration for Claude Code and Cowork
- the unified HIPAA configuration, `hipaa_full_configuration_enabled`

You will also see the HIPAA compliance and Access Transparency settings, since those two are always included. Each of these settings tells you whether the arrangement with Anthropic is in place at the organization level.